Invented or little-known subjects are the better material for an eval of a Claude agent's retrieval or tool use. A question about a famous real company or person may be answered correctly from recall, so a pass does not show that the model can do the lookup work. The subject has to be synthetic or obscure enough that recall alone cannot carry the case. A case that fails this standard is described as answerable from memory.